**Matching words that appear only in a chunk's description**

Amara works on a documentation bot for an open-source library. A user asks about a module by name, but the relevant code fragment never contains that name, so plain keyword search skips it.

Contextual BM25, shown in Python in the Claude Cookbook guide "Enhancing RAG with contextual retrieval" (September 13, 2024), fits this case. BM25 is a keyword ranking algorithm, and here it runs over two fields through an Elasticsearch `multi_match` query. A keyword can match the raw chunk (`content`) or the context generated for it (`contextualized_content`).

```python
self.es_client.indices.refresh(index=self.index_name)
response = self.es_client.search(
    index=self.index_name,
    query={
        "multi_match": {
            "query": query,
            "fields": ["content", "contextualized_content"],
        }
    },
    size=k,
)
```

This code sits in `ElasticsearchBM25.search`, which refreshes the index first and defaults to `k=20`. Each returned hit carries `doc_id`, `original_index`, `content`, `contextualized_content` and `score`.